The `url` field of a `compliance_api_accessed` activity names the organization that was read, when the activity comes from a request to the Compliance API Security posture endpoint. That endpoint reads one organization per call and takes the organization's ID in its path, `/v1/compliance/organizations/{organization_id}/security_posture`. A key for the parent organization can name any linked organization there, so `url` tells those reads apart.